`client.models.retrieve()` in the Anthropic Python SDK fetches a model's record from the Claude Models API, including the `thinking.type` values that turn off thinking (the reasoning before an answer). After confirming that `model.capabilities` is present, read `model.capabilities.thinking.types`, which has a `supported` flag under `disabled` and another under `between_tools`. This example checks Claude Haiku 5.5:

```python
import anthropic

client = anthropic.Anthropic()

model = client.models.retrieve("claude-haiku-5-5")

if model.capabilities:
    types = model.capabilities.thinking.types
    print("disabled:", types.disabled.supported)
    print("between_tools:", types.between_tools.supported)
```